`workflow_run.status_ended` is always the final status event of a dynamic workflow run in Claude Managed Agents (beta). It carries `workflow_run_id` and `result`. The `result` value is a union on `type` with these shapes:

```
{"type": "completed"}
{"type": "error", "error": {"type": ..., "message": ...}}
{"type": "stopped"}
```

Only the `error` shape has a nested `error` object, and the event itself has no top-level `error` field.